Who needs to hear about a server upgrade? At a library consortium, the engineer who hosts the interlibrary-loan agents assumed it was only her own team. But her agents get tokens from login servers that two member universities run.

That setup uses workload authorization grants, a beta feature of self-hosted Claude Managed Agents. Her server signs a grant, a short-lived JWT that identifies an agent, and trades it for an OAuth access token at the authorization server that protects an MCP server. Because the authorization servers take part in that exchange, an upgrade involves them too.

Before upgrading, she opens the new release's `CHANGELOG.md` and looks for changes to grants. She then tells the administrator of each authorization server about those changes. In her case that means both universities' administrators.